Four pieces of information go into the quickstart request that opens a Claude Managed Agents session from PHP: a reference to an agent that already exists, the ID of an environment, the async tools setting `['type' => 'enabled']` and a title. The response is a session object carrying its ID in `$session->id`. In the Anthropic PHP SDK (1.0.0 or later) the four travel as `agent:`, `environmentID:`, `asyncTools:` and `title:` on `$client->beta->sessions->create()`.

```php
$session = $client->beta->sessions->create(
    agent: ['type' => 'agent', 'id' => $agent->id, 'version' => $agent->version],
    environmentID: $environment->id,
    asyncTools: ['type' => 'enabled'],
    title: 'README summary',
);
$sessionId = $session->id;
```